**`McpClaudeAIProxyServerConfig` (TypeScript Agent SDK)**

`McpClaudeAIProxyServerConfig` is an MCP server configuration type in the TypeScript Agent SDK, the `@anthropic-ai/claude-agent-sdk` package. It has three fields, and none is optional. The `type` field is fixed to the literal `"claudeai-proxy"`, while `url` and `id` are both strings. The type declares no `headers`, `timeout` or `alwaysLoad` field.

```typescript
type McpClaudeAIProxyServerConfig = {
  type: "claudeai-proxy";
  url: string;
  id: string;
};
```